A solo trademark lawyer spends Monday morning on one client's brand dispute and the afternoon on another client's patent question. She wants the assistant that helps her draft to keep the two apart, so that facts from the first client never turn up in work for the second.

The ip-legal plugin (IP Counsel Plugin) in Anthropic's claude-for-legal GitHub repository includes a skill for this, called matter-workspace. A matter workspace keeps one client's or engagement's context separate from every other, and the skill creates, lists, switches, closes and detaches those workspaces. It is meant for multi-client private practice, whether solo, small firm or large firm, where context from one matter must not leak into another. It also serves the case where a substantive skill needs to know which matter it is working in. She runs it as `/ip-legal:matter-workspace`.